**Q: Claude Code tells me to `set your own sign-in in your shell or ~/.claude/settings.json`. I thought any variable under `env` in settings was picked up. Why the message?**

Not every variable is honored there. Claude Code ignores certain variables in `env`, and this message belongs to that behavior. It names two places where your own sign-in can go instead:

- your shell
- `~/.claude/settings.json`, the settings file in your home directory

Set your sign-in in one of those two locations, and don't count on the `env` variable that Claude Code passed over.